After hearing that one bad week is just noise, a dog-grooming shop owner asks a fair question: then how will she know when her ads have really gone wrong?

The ad-manager skill in Anthropic's Small Business plugin answers this by naming the test in advance. Its modeled response to a one-week jump in cost per lead (ad spend per lead) ends with this line:

```
If it stays above USD 70 for three straight weeks, that's real and we act.
```

So the trigger has two parts: a named cost level, and three consecutive weeks above it. The USD 70 figure is a sample for the account in the example, whose average was USD 54; it is not a universal threshold. The skill favors this approach because small accounts vary a lot week to week, and acting on a single spike harms results.